`deniedMcpServers` is Claude Code's denylist for MCP servers. It blocks nothing when unset, which is the default, and it also blocks nothing when set to an empty array `[]`. Only a populated list has an effect: servers that match one of its entries are blocked. This example blocks remote servers whose URL matches the pattern:

```json
{
  "deniedMcpServers": [
    { "serverUrl": "https://mcp.example.com/*" }
  ]
}
```